**A testing-era spend cap after a Linked billing app goes live**

A spend cap saved during testing remains in force when the Linked billing app becomes live; going live doesn't clear it. The cap, which limits what the app can bill that customer per month and was held to $50 USD or less in testing, can be raised or removed by the customer from that point on. Linked billing is a Claude Platform OAuth feature in beta.